One engineer, limited time, and a parking app's support agent expected to handle heavy traffic on the Claude API: she wants to know what to build now and what can wait. Claude Platform suggests this starting sequence for a high-volume agent, each later step tied to a trigger.

1. From the start, enable prompt caching on tool definitions. Cache writes cost 25 percent above base input pricing, recovered on the second request that hits the cache.
2. At 10 or more tools, or when baseline context usage becomes noticeable, add tool search to load definitions on demand.
3. When conversations run long enough for early results to become irrelevant, add context editing to trim old `tool_result` blocks.
4. If repetitive chains of small tool calls could run as a single batch, consider programmatic tool calling.

With six tools and brief chats, she ships step one alone.